A maintainer runs an unattended lint job with `claude -p`, Claude Code's non-interactive mode. A permission rule allows his linter program. Some runs still ended early, because Claude tried to feed file names to the linter through `xargs`, the rule didn't allow that form, and Claude gave up. He was about to loosen the rule.

He can leave the rule alone. Claude Code 2.1.348 (December 15, 2026) improved `claude -p` and `dontAsk` mode: when a permission rule allows a program but not through `xargs`, Claude runs the program directly instead of giving up.

After he updates the job to 2.1.348 or later, Claude falls back to calling the linter itself, which his rule already permits. The same improvement applies to sessions in the `dontAsk` permission mode.